**The `mcpServers` key in Claude for Desktop**

`mcpServers` is the key in `claude_desktop_config.json`, Claude for Desktop's configuration file, under which Model Context Protocol (MCP) servers are added. After adding an entry, save the file and restart Claude for Desktop. The app shows its MCP UI elements only when at least one server is properly configured. This entry adds the Spring AI Java weather server on macOS or Linux:

```json
{
  "mcpServers": {
    "spring-ai-mcp-weather": {
      "command": "java",
      "args": [
        "-Dspring.ai.mcp.server.stdio=true",
        "-jar",
        "/ABSOLUTE/PATH/TO/PARENT/FOLDER/mcp-weather-stdio-server-0.0.1-SNAPSHOT.jar"
      ]
    }
  }
}
```